Firmware for a line of smart thermostats lives on GitHub, and the team wants a Claude agent that summarizes open pull requests every morning. Their Java developer has the web address of GitHub's tool service and is looking for the place to enter it.

That address belongs in an MCP server declaration on the agent. In Claude Managed Agents (beta), the Anthropic Java SDK describes a URL-based MCP server, meaning an external tool server reached at an address, with `BetaManagedAgentsUrlMcpServerParams`. The builder takes a name and a URL, and the built object is passed to `.addMcpServer(...)` during agent creation:

```java
var agent = client.beta().agents().create(AgentCreateParams.builder()
    .name("GitHub Assistant")
    .model(BetaManagedAgentsModel.of("claude-opus-5-6"))
    .addMcpServer(BetaManagedAgentsUrlMcpServerParams.builder()
        .name("github")
        .url("https://api.githubcopilot.com/mcp/")
        .build())
    .addTool(BetaManagedAgentsMcpToolsetParams.builder()
        .mcpServerName("github")
        .build())
    .build());
```

The declaration holds no authentication. GitHub credentials go in a vault, the credential store that a session attaches.